**The `environment` list just says `TUNNEL_TOKEN` with no equals sign. Did someone forget the value?**

Nothing is missing. In the MCP tunnels quickstart for Claude Platform (research preview), the Compose file names the variable for the `cloudflared` service and leaves the token itself out:

```yaml
environment:
  - TUNNEL_TOKEN
```

You supply the value in your shell. Copy the token from the tunnel's **Connection** section in the Claude Console (click the eye icon, then copy), and set it on macOS or Linux:

```bash
export TUNNEL_TOKEN='eyJ...'
```

or in Windows PowerShell:

```powershell
$env:TUNNEL_TOKEN  = "eyJ..."
```

After that, `docker compose up -d` starts the stack.